**Why do some prepaid credit purchases in our activity feed have a `bundle_id` and others don't? And is there an ID for the purchase itself?**

On the `platform_prepaid_credits_purchased` activity from the Claude API's `GET /v1/compliance/activities` endpoint, `bundle_id` names the predefined credit bundle that was bought. It applies when the purchase was of a bundle rather than a custom amount, so don't expect it on custom-amount purchases. The paid purchase itself is identified by `purchase_id`, which looks like "cpur_01HX...". Both fields are optional and may be null, so check for them before use. The amount of credit granted is in `amount_minor_units`, whether or not a bundle was involved.